**Agent update vs. session update in Claude Managed Agents: how do I pick?**

Pick by how far the change should reach. Managed Agents (beta) offers two scopes.

`POST /v1/agents/{id}` updates the existing agent. An update that changes it bumps the version, and new sessions that aren't pinned to a specific version pick it up. Running sessions keep their pinned version. If the agent is managed with `ant apply`, edit its file and re-run instead, since an outside update makes the next `ant apply` refuse to run.

`sessions.update()` changes `tools` or `mcp_servers` on one running session and leaves the agent object untouched. It cannot attach `vault_ids`, which are set at session creation only.

Neither case calls for creating a new agent.